**Q: Once root-cause-capa raises the supplier-caused flag in Claude for Manufacturing, that counts as sign-off and the quote request goes ahead, right?**

No. A raised flag and an approved flag are different things in the supplier-escape-to-alternate-source chain of Anthropic's Claude for Manufacturing plugin. The supplier-caused flag, which records the determination that a vendor caused the defect, carries its own `approval_state`. The `supplier-quote-request` skill is told to check the gate rather than assume that the flag's existence implies approval. The gate in question is Gate 1, which requires a named human owner for the determination. When the flag is unapproved, it is reported as a finding that needs an owner, and it is not acted on.